**Effort mapping from Claude Sonnet 4.6 to Claude Sonnet 5**

The cross-model effort mapping is a rough guide for migration, based on the effort parameter that tunes intelligence against token spend. Claude Sonnet 5 at `medium` is comparable in intelligence to Claude Sonnet 4.6 at `high`. Claude Sonnet 5 at `high` is comparable to Claude Sonnet 4.6 at `max`. Benchmarks of the two models should pair runs by observed thinking length, not by the name of the effort level.